**Q: I've been saving a couple of limit resets on my paid Claude plan. I'm cancelling for a few months but will probably come back. Will they be waiting for me?**

Don't count on it. Anthropic can't guarantee that unused limit resets will be available if you resubscribe, so use them before your plan ends. You have some time to do that: cancelling a Claude Pro, Max, or Ultra subscription takes effect at the end of the current billing period, and the paid plan keeps working until then. Spend the saved limit resets during those remaining days instead of holding them for your return.